**Q: Our older Claude Managed Agents config listed the advisor among the agents. With `multiagent_20261001`, do I add it to `predefined_agents` beside the workers?**

No. An advisor, a model that the agent consults mid-turn, is not a roster entry on this beta type. `subagents.predefined_agents` holds the agents that the coordinator delegates to: ID strings, agent references and `self`. The advisor has its own member of the `multiagent` block, named `advisor`, with the shape `advisor: {"type": "enabled", "model": ...}`.

When you move off the older `coordinator` type, take the advisor entry out of the `agents` list and express it through that member. Send the whole block in one `agents.update()`, because a change of type replaces all of it. Advisor models and the `multiagent_20261001` type are not available on Amazon Bedrock.